**Server Card input properties in the MCP Inspector form**

`isRequired`, `isSecret`, `choices`, `default`, `value` and `format` control the fields that the MCP Inspector web client (2.21.0 and later) shows under **URL Variables** or **Headers** for a Server Card's remote.

- `isRequired` adds `*` and keeps **Add Server** disabled until the field is filled.
- `isSecret` masks the field and the preview, with a reveal toggle on the field.
- `choices` limits a select to those values.
- `default` pre-fills the field.
- A fixed `value` shows the header read-only, marked "(fixed by the card)".
- `format` number/boolean gives a number input or a switch, converted to the string form the remote expects.